**`typescript-json-schema` and the MCP specification's own schema**

The `typescript-json-schema` package was used to generate the schema for the Model Context Protocol (MCP) specification itself at the time of SEP-1613, a proposal created 2025-10-06. The package supported only JSON Schema draft-07, and the specification's schema referenced `draft-07`. SEP-1613 was making JSON Schema 2020-12 the default dialect for schemas embedded in MCP messages, and it raised the draft-07 reference as an open question.